**Q: I'd like to look at the actual files inside an older version of one of our Claude plugins. Is there a way to download them, and does the download get logged anywhere?**

Download Plugin Version Archive, a beta endpoint in the Claude API, returns one Plugin version's `.zip` archive exactly as stored:

```
GET /v1/organizations/plugins/{plugin_id}/versions/{version}/content
```

The path names the Plugin, then the version, and ends in `/content`. As for logging, downloads of Plugins from members' personal plugin marketplaces can be recorded on the Compliance API activity feed. That statement concerns Plugins in members' personal marketplaces specifically, and it says such downloads can be recorded.